Tom was paged three times last night, and each alert turned out to be a dropped database connection he has fixed a dozen times before. As the site reliability lead, he would like to be woken only when something needs a person's decision.

Anthropic's guide "Scaling agentic coding across your organization" (insights as of August 2025) describes an agent for this under the name intelligent on-call automation. It is one example of the specialized agents teams build on platforms like the Claude Code SDK. Such agents monitor system health, parse complex log files, correlate errors across microservices, and implement targeted fixes.

The guide says these agents can handle routine incidents like memory leaks, database connection issues, or service scaling, and that they escalate only when human judgment is required. Tom's repeated connection failures fall in the routine group, while incidents that call for judgment would still reach him.